A restriction or ban on an end customer's user profile may not appear when you read that profile on Claude Platform on AWS. Consider an internal dashboard that lists each customer's standing by reading profiles from that platform: it could miss some restricted or banned customers. The cause lies in the profile's enforcement fields, which on Claude Platform on AWS report restrictions and bans only some of the time.